**Is US-only inference a flat surcharge on every Claude model?**

No, the higher rate depends on the model. When US-only inference is on, keeping Claude's model processing on US servers, an organization on a usage-based Claude Enterprise plan is billed like this:

- **1.1x standard API rates:** Claude Opus 4.6, Claude Sonnet 4.6, and later models.
- **Standard rate:** Claude Opus 4.5, Claude Sonnet 4.5, Claude Haiku 4.5, and earlier models.

A Claude Sonnet 4.6 request therefore costs 1.1 times its standard API rate, while a Claude Haiku 4.5 request carries no uplift. Seat fees are unaffected. If your setting is locked on because of an earlier global routing opt-out or contract requirements, your existing pricing terms continue to apply.